**Q: I've started pasting one of our existing endpoints into the prompt instead of describing our conventions in the abstract. My hunch is that this steers the agent better. Am I right?**

Yes, that matches Anthropic's advice. In "How to scale agentic coding across your engineering organization," Anthropic recommends showing an agentic coding tool what success looks like through concrete examples. It gives two patterns: "Follow this existing API pattern [paste code]" and "Use this coding style [share guide]." In the first you paste real code, and in the second you share a style guide. Anthropic's reason is that examples of this kind give clearer direction than abstract requirements do, so pasting an existing endpoint is a direct use of the first pattern.